**15,172 cached task attempts across 33 settings**

Out of 15,246 task attempts run for the Claude Cookbooks latency optimization notebook's sweep, 15,172 count toward the results. They came from 3 rounds over 33 settings. Prompt caching was enabled for all of them, which each line marks with the value "on" in its `caching` field. The file that records these attempts is `sweep.jsonl`, roughly 8.4 MB in size, in `latency_optimization/results` of anthropics/claude-cookbooks.